Claude enterprise search, the "Ask Your Org" project on Team and Enterprise plans, is optimized for quick knowledge retrieval. It searches the internal sources you have connected and returns faster responses than Claude's Research feature when you need specific information. Research is built for deep, multi-step work, while enterprise search is best for everyday knowledge access.